**Decision guide: skill, subagent or hook in Claude Code**

These questions follow the advice in Anthropic's June 18, 2026 article "Steering Claude Code". A skill is a folder of instructions whose body loads when invoked. A subagent is an isolated assistant for a side task. A hook is a handler that fires on a lifecycle event.

**Is the instruction a procedure?** Deploy workflows, release checklists and review processes belong in a skill, the article said, and not in CLAUDE.md, the project file that stays in context all session. Claude Code ships with skills, and you can write custom ones.

**Do you want to watch the steps?** If so, choose a skill, because the procedure runs inside the main thread where you can see and steer it. Choose a subagent if the work is something like a dependency audit, a log analysis pass or a deep search, whose intermediate results would clutter the conversation and never be referenced again.

**Must it happen deterministically?** The article recommended a hook for this. Its examples were running linters after edits, posting to Slack on completion and blocking specific commands before they execute. A `PreToolUse` hook can inspect any tool call and deny it by exiting with code 2.

**Will the session be long and use many skills?** When Claude Code compacts the conversation, it re-injects invoked skills only up to a total budget that all of them share. If many skills were invoked, the oldest are the first to drop.

**Does the work repeat?** An agent loop is a repeating workflow that runs until a stop condition is met. According to the article, skills and hooks are the building blocks for designing one.